**Limits of `workflow_run.status_running`**

`workflow_run.status_running` marks an open dynamic workflow run in Claude Managed Agents (beta) as running when it is that run's newest status event, just as `workflow_run.status_idle` marks it idle. A run may have no status event yet. The running signal is loose in two ways: it is no evidence that any thread is at work, and a run that paused after an interrupt might go on showing as running.